The communications lead at an animal shelter has two paid campaigns running, one for adoptions and one for donations. Her board wants to know which is doing better and why site visits have shifted. She would like help from Claude, but she worries that a connected tool might alter the campaigns while examining them.

Flai Google, a free, open-source plugin made by FlaiData and listed in the Claude marketplace, includes an item named `google-reporting` that addresses this. Its description reads: "Analyze Google Analytics and Google Ads, compare campaign performance, and explain trends using the connected read-only tools." Comparing campaign performance covers the board's first question, and explaining trends covers the second. The work is done through connected tools that are read-only, meaning they read data and do not change it, which speaks to her concern about the live campaigns.